**Q: With Claude Models on Google Cloud (Anthropic managed), Anthropic runs things, so I figured my requests go straight to Anthropic's IPs. Is that what I should allow in the firewall?**

No, your API requests go to Google first. On Claude Models on Google Cloud (Anthropic managed), they are sent to Google Cloud's gateway at `claude.googleapis.com`, and the gateway forwards them to Anthropic.

Since your network connects to that gateway, Anthropic's inbound IP addresses (the ranges for reaching the Claude API, Claude Console, and claude.ai) don't apply to those API requests. A network that restricts outgoing traffic needs to be able to reach `claude.googleapis.com` for them.